**Where an Admin API key is not accepted: service accounts in workspaces**

An Admin API key cannot authorize requests that list, create, get, update or delete a workspace's service account members in the Claude API beta. What those requests need is an OAuth access token that has the `org:admin` scope. Such a token comes either from a workload identity federation rule or from running `ant auth login --scope org:admin`. The requirement applies to the service account workspace member endpoints, whose paths begin with `/v1/organizations/workspaces/{workspace_id}/service_accounts`.